Sidekick is the AI teaching assistant offered by the education company ClassDojo and powered by Claude. According to Anthropic's case study of ClassDojo, every teacher gets the assistant. It helps with lesson planning, creating activities and developing interventions for individual students, and the study says it eliminates hours of administrative work.